After summarizing a long chat with a single `messages.create()` request and its `compaction` param, Diego moves his travel-planning agent to an automatic tool loop and tries to copy the same param across. It can't be set there.

The tool runner in the Anthropic Python SDK, `client.beta.messages.tool_runner()`, sends many requests in a loop, and with that param every one of them would compact again, replacing the history with a summary each time. The runner offers a method that schedules one compaction for after the current turn. Diego creates the runner with `betas=["compact-2026-09-04"]` and calls it when he chooses:

```py
for message in runner:
    if message.usage.input_tokens > 100_000:
        runner.compact_before_next_turn()
```

He also checks his other params, because `compact_before_next_turn()` raises if `context_management` has a `compact_*` edit.